**Spec removal and the library in your dependency file**

Kwame runs platform operations for an internal tools team. He reads that a feature has been deleted from the Model Context Protocol (MCP) specification and worries that the next routine update of his MCP SDK will strip out the matching functions. He freezes all SDK upgrades as a precaution.

The freeze rests on an assumption that the MCP feature lifecycle policy does not make. Removing a feature from the specification does not oblige an MCP SDK to drop that feature from its releases. The timeline for dropping it is governed by the SDK's own revision-support policy.

Kwame should read the revision-support policy of the SDK that his team uses and plan upgrades from that. One specification rule still applies: implementations that target the next Current revision, where the feature is absent, must not depend on it.